Whimsical's plugin for Claude can create six kinds of visual content, going by its listing in the Claude marketplace: flowcharts, sequence diagrams, architecture diagrams, mind maps, wireframes and interactive UI designs. Three of the six are flowcharts or diagrams by name, one is the mind map, and the last two, wireframes and interactive UI designs, concern user interfaces.